Fifteen versions of a single flow, generated to gather colleagues' reactions, is one example of the daily work that Claude Design handles for its builder; wireframes of early ideas are another. This fits his view that improving models shift the most important work toward the start of the process, where ideas are formed, teams align and early feedback comes in, as the models get better at producing production software. The argument comes from Nate Parrott, a product designer at Anthropic.